Tomás, a systems administrator at a publishing house, plans to move the editors' shared drive to a new server. His director will not sign off until he sees what the move affects and how it can be undone. For this, the Operations plugin from Anthropic's anthropics/knowledge-work-plugins repository offers a slash command that creates a change management request:

```
/change-request
```

The command covers impact analysis, a rollback plan and approval routing. Tomás types it and describes the change. He receives an impact analysis, a risk assessment, a rollback plan and a communication template, ready for approval.

A description of the change is the only input needed for standalone use. Change requests are "supercharged" when an ITSM tool and a project tracker are connected through MCP.